**Q: Can I ask Anthropic for an archive of the screenshots from last week's computer use runs?**

Look in your own environment instead. The computer use tool is client-side: your application executes Claude's actions, so screenshots and files are captured and stored in the environment that you run, not by Anthropic. If you want a history of screenshots for debugging, your own system is where it has to live.

On data retention, the tool's ZDR status is eligible, with one condition: restrictions apply to Covered Models. Check whether the model that you use for computer use is a Covered Model before assuming that the eligibility applies without limits.